Running Claude on a cloud platform does not mean giving up pre-send token counts. Both forms of Claude Models on Google Cloud (Anthropic managed and Google managed) offer token counting as a stable feature, and so do Microsoft Foundry, Claude Platform on AWS and Amazon Bedrock, in addition to the Claude API. One platform has a specific route: on Amazon Bedrock's bedrock-runtime, also stable, the count comes through Amazon Bedrock's `CountTokens` API.